The Workspace Admin role, combined with the developer role in a Claude Console organization, lets a user add that workspace to a **Selected** OpenTelemetry destination or remove it. A **Selected** destination receives spans only from the workspaces chosen for it. On the OpenTelemetry settings page, set the **Workspace** filter to the workspace, then open **More actions** in the destination's row. Claude Platform on AWS has no Workspace Admin role in its Console; there the IAM policy determines who can add or remove a workspace.